The charts in a smart report, the Claude Enterprise analysis of a team's Claude usage, are all interactive. Clicking a workstream (one of the groups into which Claude sorts the transcripts) opens the sessions it contains, ranked by cost. Each session lists a one-paragraph summary, the product used, the date, and the output type. Sessions that Claude identifies as involving restricted topics are an exception and carry no summaries.